**Q: I've used plenty of Slack bots that either reply or don't. What options does Claude Tag choose between when a message comes in?**

Claude Tag, Anthropic's product for adding Claude to a Slack channel, has chosen among four moves since its August 13, 2026 update, using context from across the channel:

- **Reply inline**, when the answer is short, verifiable and something the channel doesn't already know.
- **Start deeper work in a thread**, when a message deserves real time.
- **Route the message to work it has in flight**, when the message adds to a workstream Claude already has open.
- **Say nothing**, when nothing is called for.

These four moves took the place of a lightweight classifier's single yes-or-no call on each message.